The Contentsquare plugin for Claude comes with four recommendation tools. Their exact names are recommendMappings, recommendGoals, recommendPageGroups and recommendSegments. They sit in the tool list on Contentsquare's Claude marketplace page next to the plugin's compute, search and top-error tools, as four of the 21 tools that the listing shows.